The "Required workflow" in Anthropic's warehouse skill skeleton (June 3, 2026) tells Claude how to use the semantic layer, the governed default path for data questions, in four steps:

1. Load: load the semantic layer, with instructions for each runtime and fallbacks.
2. Discover: search measures and dimensions by keyword.
3. Compile + run: build the spec, compile it to SQL, then execute.
4. Fallback: write raw SQL via `references/*.md`, only if discovery finds no relevant metric or the compile fails.